Before promising her team that Claude can reach their recipe app's private ingredient database, a developer wants a proof of concept on her laptop by this afternoon. She is unsure whether she has to build a full cluster deployment just to try it.

She does not. MCP tunnels on Claude Platform, a research preview feature that connects Claude to a private MCP (tool) server, have a quickstart built on Docker Compose with manual credential provisioning. In that approach she copies the tunnel's domain and token from the Claude Console herself and uploads her own CA certificate. It is the shortest path for local testing.

When the recipe app moves toward launch, she should switch to the production guidance. Anthropic provides two guides for production deployments: Deploy with Helm and Deploy with Docker Compose.